**Trading Comparables and Precedent Transactions Compared**

Two market-based valuation tables appear in the equity research initiation report template of the initiating-coverage skill, found in the equity-research plugin of Anthropic's anthropics/financial-services repository. Trading comparables look at listed peers, while precedent transactions look at past acquisitions. In both, EV stands for enterprise value and EBITDA for earnings before interest, taxes, depreciation and amortization.

| Aspect | Trading comparables | Precedent transactions |
|---|---|---|
| Inclusion | Part of the valuation analysis | Only if applicable |
| One row is | A company, with peers first and the covered company last | A deal |
| Identifying columns | Company, ticker | Date, target, acquirer |
| Size column | Market cap ($B) | Deal value ($B) |
| Multiples | EV/Revenue and EV/EBITDA, each for 2024E and 2025E | EV/Revenue and EV/EBITDA |
| Other columns | Revenue growth, EBITDA margin | Premium |
| Summary | A separate statistical summary as Part 2 | One median row |
| Data credited | FactSet, company filings, firm estimates | Capital IQ, company filings, firm estimates |

The structural difference is largest in the summary. For comparables, the template insists on a two-part layout in which the individual company data forms Part 1 and the statistics form Part 2. The deal table is a single block whose closing median row covers the two multiples and the premium, leaving deal value blank.

The data vendors differ as well: FactSet is named under the peer table and Capital IQ under the deal table, and each line also credits company filings and the firm's estimates. After the deal table comes a control premium analysis, a discussion of the premiums that are typical in the industry.